**Code review: a chargeback script for Claude Enterprise tags (Python)**

A teammate's script reads the Usage and Cost Analytics API to report cost by the tag key `department`. It is meant to include chat and session tags, the labels on chats and on Claude Code and Cowork sessions outside claude.ai projects, a beta report for eligible Claude Enterprise organizations. The submitted loop printed each amount as dollars:

```python
for row in rows:
    department = row.group.tags["claude_apps"]["department"]
    print(f"{department}: ${row.cost.amount}")
```

**Comment 1: the unit is wrong.** Amounts come back in cents, so the dollar sign misstates every line.

**Comment 2: handle the row without a value.** The response contains a row per tag value with usage or cost, and another for usage with no value. Use `or {}` and `.get()` so that the lookup tolerates a missing value.

**Comment 3: flag unknown values.** Anything beginning with `anthropic:unknown` is not among the tag's values, so it shouldn't be billed as a department.

**Comment 4: check the grouping string.** Only the bracketed key is yours to change. `claude_apps` must stay exactly as it is.

The revised version, with `ANTHROPIC_API_KEY` holding the Analytics API key:

```python
client = anthropic.Anthropic()

rows = client.beta.organization.analytics.cost.list(
    starting_at="2026-12-01T00:00:00Z",
    ending_at="2027-01-01T00:00:00Z",
    group_by=["tags.claude_apps[department]"],
    limit=1000,
)

for row in rows:
    tags = row.group.tags or {}
    department = tags.get("claude_apps", {}).get("department")
    if department and department.startswith("anthropic:unknown"):
        department = f"{department} (not a tag value)"
    print(f"{department}: {row.cost.amount} cents")
```